A woman who runs a small pottery studio wants a simple web app for booking wheel time, but she has never rented a server and has no wish to learn how. She already uses Claude and wonders whether something could handle the whole job from a description.

The Claude marketplace lists a connector called Caffeine at claude.com/marketplace/plugins/caffeine. Its tagline reads: "Describe an app and Caffeine builds, deploys, and hosts it — no servers, no setup." That sentence covers the three jobs she wanted to avoid doing herself, which are writing the app, putting it online and keeping it hosted. Her part would be the description. The listing page has an "Add to Claude" link for adding the connector, and Caffeine requires a caffeine.ai account.